An architecture firm built a security server that reviews only the documents staff upload to Claude, so its developer switched prompt screening off. His connection test keeps timing out, and he assumes the prompt time limit is irrelevant to him.

That limit still matters. With Inference hooks in a Claude Enterprise organization, **Prompt verdict timeout (ms)** caps the wait for the AI security server's allow or deny verdict on a prompt. It stays editable while **Check prompts and tool calls** is off, because two other things use it: **Test connection**, which sends a synthetic test prompt, and the circuit breaker's recovery checks, which send a prompt after the breaker trips.

He can adjust the value within 1 to 10,000ms and click **Save changes**. File checks, which are in beta, have their own setting, **File verdict timeout (ms)**.